A two-person team running a recipe-translation service wants one workspace to stop sending safety data to their Google Cloud bucket, and they'd rather click than script.

The Claude Console handles this for Enterprise Frontier Safeguards (EFS, in beta) customer-owned storage, the feature that keeps Sealed Safety Data in your own bucket. After the workspace's open Safety Cases have been answered and have closed, open its [Data retention](https://platform.claude.com/data-controls/retention) page and choose a new destination:

* another bucket under **Sealed Safety Data storage**, after talking to the Anthropic account team;
* the **Anthropic managed** card; or
* the **Legacy ZDR** (Legacy Zero Data Retention) card, if it's listed.

Either card takes the workspace off EFS. A second setting needs a look as well: if **Safety Case and Transcript storage** still shows the old bucket, change it too. Then save. To retire the bucket entirely, repeat this for every workspace that uses it.